A growth analyst at a fitness app has inherited a Braze account from a colleague who left. He needs to see which campaigns exist, look closely at one spring promotion, and check its numbers over time.

The Braze connector for Claude, found in the Claude marketplace, lists three campaign tools that line up with those needs:

```
get_campaign_list
get_campaign_details
get_campaign_dataseries
```

By their names, `get_campaign_list` answers the question of what exists, `get_campaign_details` concerns the particulars, and `get_campaign_dataseries` concerns the data series. The spelling of the last one deserves attention: the campaign tool writes `dataseries` as one word, while the canvas counterpart is `get_canvas_data_series`, with an underscore. All three campaign tools are read tools, since the connector's limited write support covers only content blocks, email templates, and media library asset uploads.